Writing your own agent loop, running your own tools, and operating your own infrastructure leaves you with more control than any other way of building with Claude. Of the three available paths (the other two being the Claude Agent SDK and Claude Managed Agents), the one that works this way is the Messages API.